At an online furniture retailer, Gretchen narrowed the model choices in the admin console and confirmed that developers' Claude Code cloud sessions obeyed. The company's Claude Tag sessions carried on unaffected, and she suspected a typo in her list.

The list is probably fine. Claude Tag sessions run in cloud environments, but they don't receive Claude Code server-managed settings, which are the settings delivered from the admin console. An `availableModels` allowlist placed there never reaches them.

Gretchen has two places to look. To set the model for Claude Tag sessions, she should follow "Choose the model for a scope" in the Claude Tag admin guide. If her organization runs those sessions in a self-hosted environment, on its own compute, they still read the managed settings file in the runner image, and that file can carry the `availableModels` list.